A backend engineer replaced her old Zoom credential with a fresh one this morning while Claude Code was still open. She is unsure whether the running session will notice the change by itself.

For the Zoom Plugin for Claude, in Anthropic's knowledge-work-plugins repository, one more step is required. The plugin's MCP servers, the Zoom-hosted connections that give Claude live tools, take bearer tokens from `ZOOM_MCP_ACCESS_TOKEN`, `ZOOM_DOCS_MCP_ACCESS_TOKEN`, and `ZOOM_WHITEBOARD_MCP_ACCESS_TOKEN`. After setting or rotating any of these tokens, the user must restart Claude Code or re-enable the plugin, so that the MCP servers restart with the new environment.

Her sequence is to export the new value, for example:

```bash
export ZOOM_MCP_ACCESS_TOKEN="your_zoom_user_oauth_access_token"
```

and then either restart Claude Code or re-enable the plugin. The same rule applies the first time a token is set.